Forced tool use applies to the Claude API's beta advisor tool through `tool_choice`, written `toolChoice` in Java and PHP and `ToolChoice` in C# and Go. The value that makes the executor model consult the advisor model is:

```json
{"type": "tool", "name": "advisor"}
```

Two conditions must hold. The executor has to be a model that accepts forced tool use, and the request cannot use manual extended thinking (`thinking: {type: "enabled"}`) in place of adaptive thinking. Failing either one returns `400 invalid_request_error`.